One-way migrations deserve testing before traffic moves, and the step from a fixed thinking budget to adaptive thinking is one-way on any Claude 4.7 or later model. An application that lands on Claude Opus 5.6, for example, cannot resume sending its earlier budget, because the Claude API returns status 400 for that kind of request. The rejected piece is the extended thinking setting, `thinking.type` with the value `"enabled"`.